An application receives a Claude API answer whose ordinary text declines to help, and no second model was tried even though fallback was set up. That outcome is expected. Fallback, the resending of a request to a different model, isn't set off by a decline written as regular text. It is built for a classifier refusal, which a safety check produces and which is identified by `stop_reason` having the value `refusal`.